Helen's newsroom reshuffles its developers each quarter. Her Go tool must check one person's membership in an Anthropic workspace, change it, or take the person out. She copied the call that adds people, kept the workspace ID as the string argument, and got it wrong.

In the Anthropic Go SDK, the beta methods `Get` (GET), `Update` (POST) and `Remove` (DELETE) on `client.Beta.Organization.Workspaces.Members` act on /v1/organizations/workspaces/{workspace_id}/members/{user_id}. Their positional string argument is `userID`, not `workspaceID`, and a params struct comes next. `Get` and `Update` return `*anthropic.BetaWorkspaceMember`, while `Remove` returns `*anthropic.BetaOrganizationWorkspaceMemberRemoveResponse`.

```go
// getParams:    anthropic.BetaOrganizationWorkspaceMemberGetParams
// updateParams: anthropic.BetaOrganizationWorkspaceMemberUpdateParams
// removeParams: anthropic.BetaOrganizationWorkspaceMemberRemoveParams
m, err := client.Beta.Organization.Workspaces.Members.Get(ctx, userID, getParams)
m, err = client.Beta.Organization.Workspaces.Members.Update(ctx, userID, updateParams)
res, err := client.Beta.Organization.Workspaces.Members.Remove(ctx, userID, removeParams)
```